**Q: New to managed agents on Claude Platform. What are the steps from nothing to a running agent, and where does my while loop go?**

You don't write the while loop. With a managed agent, you delegate the loop, the sandbox and the resumability to Anthropic, and your app only sends events and reads events (the messages flowing in and out of a run).

The flow has five steps:

1. Create an agent (model, system prompt, toolset).
2. Create an environment, which defines where the agent runs.
3. Create a session, a single run of the agent in that environment.
4. Send events in, such as a user message.
5. Stream events out as the agent works.

Open the event stream before sending the first message, because it only delivers events that occur after it opens.